**Making past deals comparable to the company being valued**

Multiples from earlier acquisitions call for some care before they are carried over to a target company. The deals may have been done for different reasons, so differences in rationale need an adjustment. Markets may have changed, so conditions when the deals happened should be compared with conditions today. Timing matters as well, and more recent deals should count for more. These three considerations appear in the precedent transactions guidance of the valuation-methodologies reference, which belongs to the initiating-coverage skill in the equity-research plugin of Anthropic's anthropics/financial-services repository.